The check on `event.data.type` comes right after signature verification in the example Python webhook handler for self-hosted Claude Managed Agents workers (beta). Here `event` is the verified object that `client.beta.webhooks.unwrap()` returned. The handler compares the type with `session.status_run_started`, the one event that starts the worker. Every other type is answered with status 200 and the body `{"status": "ignored"}`, and the handler starts no work for it.

```python
event = client.beta.webhooks.unwrap(raw.decode(), headers=headers)
if event.data.type != "session.status_run_started":
    return {"status": "ignored"}, 200
```